Omar's research agent hands parts of its work to helper agents, and he is building a dashboard with one live pane per helper. He tried sorting the streamed chunks by which helper produced them, but every chunk seems to belong to nobody, and the helper panes stay empty.

In the Claude Agent SDK, those helpers are subagents, and stream events don't cover them. With partial messages enabled, stream events come from the main session only; token-level deltas produced by subagents aren't forwarded. The `parent_tool_use_id` field on a stream event is always `None` in Python (`StreamEvent`) and always `null` in TypeScript (`SDKPartialAssistantMessage`), so it can't be used for routing.

To attribute output to a subagent, Omar should read complete messages instead, because those carry `parent_tool_use_id`. His main pane can keep streaming chunk by chunk, while the subagent panes fill from complete messages.